An hour after uploading a finding, a reviewer at a robotics-programming assistant notices that he chose the wrong outcome. Meanwhile, a colleague wants to retire the workspace's storage bucket this week.

Enterprise Frontier Safeguards (beta) has a rule for each problem. The upload is a response file, the team's answer to a Safety Case, which is Anthropic's request to investigate messages. The first valid response that Anthropic reads is the one that counts, and it can't be changed afterward. Until that read happens, the reviewer can replace the file, so he should do it right away.

The colleague should hold off. Before changing or removing a workspace's safety data bucket or Case bucket, respond to its open Safety Cases and wait until they close. If the bucket changes or disappears first, Anthropic might not read the response file.